`intervention_id` is the file-safe identifier that the clinical-trial-protocol skill, part of Anthropic's anthropics/healthcare GitHub repository, creates for each medical device or drug it writes a protocol for. The skill's initialization step, defined in `references/00-initialize-intervention.md`, tells Claude to derive it from the intervention name in three operations: convert the name to lowercase, replace spaces with hyphens, and remove special characters. Two worked examples appear in that file:

```
"Pembrolizumab" → "pembrolizumab"
"CardioSync Pacemaker" → "cardiosync-pacemaker"
```